**Self-check: the learning outcomes of "Building Effective Human Agent Teams (Beta)"**

The Claude Academy course "Building Effective Human Agent Teams (Beta)" lists four things that a learner should be able to do by the end. Each outcome starts with a different verb, and the prompts below turn them into a check you can run after finishing. Two terms appear throughout. Single-player AI is the use of AI as an assistant for completing tasks, and the move to multiplayer AI is what the course compares to building a human-agent team.

**Explain.** The first outcome concerns how work changes when your team goes from single-player AI to multiplayer AI. Check yourself by describing that change aloud to a teammate who has not taken the course.

**Distinguish.** The second outcome sets a multiplayer agent beside a traditional chatbot and asks you to tell their capabilities apart. Try writing two columns, one for each, from memory.

**Identify.** The third outcome is about team norms, specifically the ones that help multiplayer agents support your team effectively. List the norms you remember, then mark which of them your team already has.

**Apply.** The fourth outcome covers the four principles of healthy human-agent teams, which are clear roles, a written north star, gradual release, and the right information access. Because the verb is "apply," reciting the list is only part of the check. Take each principle in turn and write down how you would put it to use on your own team.